**Decision guide: is the Claude for Nonprofits day-one webinar the right session?**

These questions help a nonprofit employee judge Anthropic's webinar "Claude for Nonprofits: A Staff Guide to Making Claude Useful on Day One."

**Is it meant for my role?** The session is for staff at nonprofits, and it is built so that what they learn is useful the same day.

**How much time does it take, and when can I watch?** It lasts 45 minutes and is available on demand.

**Does my plan matter?** Team and Enterprise are both covered, with each one labeled.

**My work lives in another tool. Is that addressed?** Yes. The webinar shows what is different after that tool is connected to Claude and explains how to connect it.

**What if I can't make the connection myself yet?** The session covers what to ask an admin to switch on. It also says attendees leave with a short note for whoever manages their account.

**I'm unsure what I'm allowed to put into Claude. Will I find out?** The webinar's page lists this among the takeaways: attendees learn what their own organization's AI use policy lets them put in.

**What will I have at the end?** Besides the note and the policy understanding, the page promises one piece to send this week and one thing to do again next week so that the practice sticks.